**A stranger on a forum posted a YAML request body for `ant`. It's only data, so is there any risk in feeding it to stdin?**

There is. `ant`, the command-line tool for the Claude API, expands file references inside a stdin document. A file reference is a path prefixed with `@`, such as `@./notes.txt`. The CLI reads each file the document names and sends the contents in the request.

Such a document can name any file that your user account is able to read. The YAML therefore has a say in which local files leave your machine. Use a stdin document, JSON or YAML, only when you trust where it came from as much as you trust your own command line.